**Sorting the Admin API into three bins**

Picture every Admin API endpoint placed in one of three bins according to who may call it. The callers are Claude Console (Claude Platform) organizations and Claude Enterprise (claude.ai) organizations. They share one API, but each type authenticates with its own kind of Admin API key.

**Bin one: open to both.** Members and invites are here, and they are literally the same endpoints for either type. The IP allowlist endpoints are here too, in beta on both sides. So is the Usage and Cost Analytics API for usage and cost reports.

**Bin two: Claude Enterprise only.** This bin holds groups, custom roles (read-only), plugins, project tags, Claude Tag, Claude Academy enrollments and spend limits. Two items carry a beta label: project tags and Claude Tag. One carries an exception: a Claude Enterprise organization with HIPAA readiness enabled does not get the Claude Academy enrollment endpoints. The Claude Enterprise Analytics API also belongs in this bin, which gives a Claude Enterprise organization a second route to usage and cost reports. A Claude Console organization gets its reports through the Usage and Cost Analytics API.

**Bin three: Claude Console only.** Workspaces, API keys and rate limits end up here, out of reach of a Claude Enterprise organization.

Two similar-sounding names land in opposite bins. *Spend limits* are available to Claude Enterprise and not to Claude Console; *rate limits* are available to Claude Console and not to Claude Enterprise. A script that handles "limits" has to know which kind it means and which organization type its key belongs to.